A Managed Agents agent that uses an MCP server can also keep the agent toolset, with both web tools disabled and the auto permission policy as the default. In the Claude PHP SDK, web search and web fetch each get a config object with `enabled: false`, and the policy is wrapped in a default config. These pieces, all from the beta namespace `Anthropic\Beta\Agents`, are assembled by `BetaManagedAgentsAgentToolset20260401Params`. The result is listed in `tools` beside the MCP toolset.

```php
use Anthropic\Beta\Agents\BetaManagedAgentsAgentToolset20260401Params;
use Anthropic\Beta\Agents\BetaManagedAgentsAgentToolsetDefaultConfigParams;
use Anthropic\Beta\Agents\BetaManagedAgentsAutoPolicy;
use Anthropic\Beta\Agents\BetaManagedAgentsWebFetchToolConfigParams;
use Anthropic\Beta\Agents\BetaManagedAgentsWebSearchToolConfigParams;

$webOff = [
    BetaManagedAgentsWebFetchToolConfigParams::with(enabled: false),
    BetaManagedAgentsWebSearchToolConfigParams::with(enabled: false),
];
$default = BetaManagedAgentsAgentToolsetDefaultConfigParams::with(
    permissionPolicy: BetaManagedAgentsAutoPolicy::with(),
);
$agentToolset = BetaManagedAgentsAgentToolset20260401Params::with(
    defaultConfig: $default,
    configs: $webOff,
);
```